**Sending Claude a 40k-token document. How do I keep the analysis tied to what it really says?**

Ask for quotes first. For tasks involving long documents, meaning more than 20k tokens, instruct Claude to extract word-for-word quotes before it performs the task. Your 40k-token document is well past that threshold. The order matters here: extraction comes first, and the analysis follows. Working this way grounds Claude's response in the actual text and reduces hallucinations, the term for generated text that is factually incorrect or inconsistent with the given context. Request exact wording, since the technique depends on verbatim quotes. You can also tell Claude to state "No relevant quotes found" when nothing applies, and to base its analysis only on the quotes that it extracted.